A warehouse robotics company turns on IPv6 at one site and needs Claude to accept traffic from the new range. The developer expects an "add one entry" call, but the update works on the full list.

With the Admin API's IP allowlist endpoints, which are in beta, the procedure is to read the list and then send `POST /v1/organizations/ip_allowlist` with every range that the list should hold. Two fields are required: `ip_ranges`, and the `ip_ranges_version` returned by the read. In the Python SDK, which sends the beta header `admin-ip-allowlist-2026-10-22` automatically:

```python
client = anthropic.Anthropic()

current = client.beta.organization.ip_allowlist.retrieve()

allowlist = client.beta.organization.ip_allowlist.update(
    ip_ranges=["198.51.100.0/24", "203.0.113.0/24", "2001:db8::/48"],
    ip_ranges_version=current.ip_ranges_version,
)
```

Here the stored list held the two IPv4 ranges, so the request keeps both and adds `2001:db8::/48`. In a Claude Console organization, this write needs an access token.